**Q: I pay for Claude Max, and my company gets Claude through Bedrock. Surely one of those can be linked to a third-party app to cover its Claude usage?**

Neither can. Linked billing, the beta feature that lets Anthropic bill your Claude Console organization for usage in a third-party app, requires an organization billed directly by Anthropic. Three groups are excluded:

- Organizations that get Claude through a cloud provider, such as Bedrock, Vertex AI, or Foundry
- Claude subscription plans: Pro, Max, Ultra, Team, and Enterprise
- Claude Console organizations that pay through the AWS, Google Cloud, or Azure marketplace

Your Max plan falls in the second group and your company's Bedrock setup in the first.